**The sentry-autofix agent's Sentry tool allowlist**

The agent in the sentry-autofix quickstart, a Claude Managed Agents example in anthropics/claude-quickstarts, allowlists five tools from the Sentry MCP server:

- `get_sentry_resource`
- `find_organizations`
- `search_issues`
- `search_events`
- `analyze_issue_with_seer`

This allowlist is separate from the OAuth scopes on the Sentry credential, which the `sentry-login` helper requests when it stores tokens in the vault.